**True or false: six claims about the Compliance API Activity Feed**

The Activity Feed is the Compliance API's log of activity in an organization. Judge each statement before reading the answer.

**1. "Every activity can be queried within a minute."** False, though close. One minute is the rule, with two exceptions: some `ccr_session_deleted` activities take longer, and Security posture activities can also arrive later.

**2. "Activities are kept for 6 years."** True. That is the retention period.

**3. "So a newly enabled organization can look back 6 years."** False. The feed begins recording when the Compliance API is first enabled for the organization, and activity from before that point is not backfilled.

**4. "An entry can be older than the day the Compliance API was enabled."** True in one case. When the organization is enrolled in Access Transparency, those events are recorded even while the Compliance API is off, so some may predate enablement.

**5. "A page with 60 entries at `limit=100` must be the last page."** False. `limit` is a ceiling (100 by default, 5,000 at most), and a response can fall short of it while `has_more` is `true`. Only `has_more: false` marks the end. Within each page, activities run newest first, and equal `created_at` values are ordered by activity ID.

**6. "A loop that checks `has_more` works on every paginated Compliance API endpoint."** False. The cursor scheme and the page-token scheme both return `has_more`, but the local and remote session endpoints do not. They return `next_page` alone, and a client stops when `next_page` is `null`.